Pretending to have a warm connection with a prospect looks like a mail merge and costs the sender credibility in the very first line, which makes it worse than admitting the email is cold. On that reasoning, when the only thing known about a prospect is that they fit the category, Claude is directed to keep the message shorter, make it openly cold, and label it as cold. The rule comes from the outreach-composer skill in Anthropic's Small Business plugin.